**Meta-summarization: split, summarize, merge**

Meta-summarization is a chunking technique for producing one summary from text that is too large for Claude to handle in a single request. The application first breaks the document into smaller, manageable chunks. Claude then summarizes each chunk separately through the Claude API. Finally, Claude receives those chunk summaries and merges them into one summary of the entire document. Legal summarization is a frequent setting for the method, because long documents, or many related documents handled at once, often surpass Claude's context window, the amount of text that fits in one request.